**Q: I heard there's a way to let Claude work on a Webflow page without the live site changing in the meantime. True?**

True, and the feature is called a page branch. In Webflow, a page branch is a private copy of a page. According to the Webflow listing on the Claude marketplace, if you point an agent at a page branch, your live site stays untouched while the work is under way. The condition matters: that assurance is tied to directing the agent at the branch. The listing adds that whatever the agent builds opens in Webflow's visual editor, where you review and adjust it before publishing.